**On our Windows machines I have no write access to HKLM. Does that rule out delivering Claude Code policy through the registry?**

No. Claude Code managed settings, the policy your organization enforces on developers' machines, can also be delivered as a Windows `HKCU` registry value. That mechanism is the one to use when you can't write the machine-level `HKLM` key.

Claude Code reads the `HKCU` value at startup and checks for changes every 30 minutes, the same schedule as `HKLM` policy. One caution applies: when more than one mechanism delivers a policy to the same machine, Claude Code by default uses one and ignores the others.